**Q: Before adding the ARAG Spain Insurance Products connector to Claude, I'd like to see exactly what tools it exposes. How many are there, and what are they called?**

The ARAG Spain Insurance Products connector for Claude provides four tools. Their exact names are:

```
calculate_rental_price
get_arag_contact_details
get_rental_product_information
record_ui_action
```

These are the tools shown on the connector's Claude marketplace listing. For context, the connector supports ARAG Home Rental at launch, an insurance product for landlords of residential properties in Spain. It can explain the available protection, request an indicative annual price and provide approved ARAG Direct Sales contact details. InfiniteWatch publishes and operates it with ARAG's authorisation.